Whether a household can cover its coming capital calls is best judged against actual cash, not an estimate. Future-dated calls, listed by fund and date and delivered alongside the household's cash balances, make that check possible, although calls that already occurred fall outside this data because it is forward-looking only. The data is Addepar's upcoming capital activity, which the alts-brief skill of Anthropic's Claude for Financial Advisors plugin draws on when Addepar is connected.